**Q: I want to give Claude a system prompt from Go. I tried `System: "Be very serious at all times."` Isn't it a plain string?**

No. In the Anthropic Go SDK, the `System` field of `anthropic.MessageNewParams` takes a slice of text blocks, typed `[]anthropic.TextBlockParam`. Put your instruction in the `Text` field of a block:

```go
message, err := client.Messages.New(context.TODO(), anthropic.MessageNewParams{
	Model:     anthropic.ModelClaudeOpus5_6,
	MaxTokens: 1024,
	System: []anthropic.TextBlockParam{
		{Text: "Be very serious at all times."},
	},
	Messages: messages,
})
```

You had the right field. The system prompt sits in `System`, next to `Messages`, while `messages` remains your `[]anthropic.MessageParam` slice of conversation turns for the Claude API request.